Even a script that is only waiting for your answer gets ended in one recovery scenario of Claude Managed Agents (beta) with async tools. The server resumes its work on a `running` thread, and an `exhausted` error from outside a model request comes at that point (a `session.error` event with `retry_status` type `exhausted`). The thread goes idle while its scripts remain open, and its next run removes every one of them. The reason on the idle event for this scenario is `retries_exhausted`.